**My follow-up request has no `fallbacks` field, yet the error says "fallback"**

*I only appended a user message and resent the history to the Claude API. What's it complaining about?*

```text
messages.{i}.content.{j}: Input tag 'fallback' found using 'type' does not match any of the expected tags: {tags}
```

The complaint is about the history, not about the `fallbacks` field. An earlier response used server-side fallback, the beta feature that retries a refused request on another model, and it contained a content block of type `fallback`. You replayed that block in a request that has no `server-side-fallback` beta, and the API answers that combination with this 400 `invalid_request_error`. Add the beta, such as `server-side-fallback-2026-07-01`, to this request and keep it on the rest of the conversation.